`ArchiveAgent` is the IAM action on Claude Platform on AWS that authorizes `POST /v1/agents/{id}/archive`. Agents can be archived but not hard deleted. The action's name starts with `Archive`, so a policy that denies `aws-external-anthropic:Delete*` has no effect on it. To shut every write route under `/v1/agents`, a policy denies `ArchiveAgent` along with `CreateAgent` and `UpdateAgent`.